**What does file handling through the Claude bash tool look like? Examples, please.**

Claude requests ordinary shell commands, and your application runs them in the bash session it owns, since the bash tool is a client-side tool. Three common file operations are data processing, searching and backups:

```bash
# Process data
wc -l *.csv && ls -lh *.csv
# Search files
find . -name "*.py" | xargs grep "pattern"
# Create a backup
tar -czf backup.tar.gz ./data
```

The first counts lines in the CSV files and lists their sizes. The second looks for a pattern across Python files, and the third packs the `./data` directory into a compressed archive named `backup.tar.gz`.